If your self-hosted Claude Managed Agents server refuses an agent definition copied from the hosted service, look at the skills it names. Any of `pptx`, `docx`, `xlsx`, or `pdf` causes the refusal, because these are prebuilt skills and a self-hosted server doesn't have them. To keep the capability, get the skill's source from https://github.com/anthropics/skills and add it to your server in the form of a custom skill.